The policy-lookup skill in Anthropic's human-resources plugin ends with two tips for users. The first is to ask in plain language: "Can I work from Europe for a month?" is better than "international remote work policy." The second is to be specific, because "PTO for part-time employees in California" gets a better answer than "PTO policy."